**I'm designing our rollout of Enterprise Frontier Safeguards for customers and keep going back and forth: should each customer bring a bucket and encryption key, or should we keep those ourselves?**

Anthropic's recommendation is that you, the platform, hold both, and make an exception when a customer needs their own bucket and key. In Enterprise Frontier Safeguards (EFS), which is in beta for customer traffic, the bucket receives Sealed Safety Data (encrypted copies of prompts and responses) and related metadata. The optional customer-managed key encrypts a workspace's data.

Two further things follow from the choice. It sets who is affected when a key or bucket fails, and it sets whether a customer might see parts of your prompts.